Release status for programmatic tool calling is stable. The feature, which has Claude call a developer's tools from code in a code execution container, holds that status on each of four platforms: the Claude API, Claude Platform on AWS, Claude Models on Google Cloud (Anthropic managed) and Microsoft Foundry (hosted on Anthropic). It requires code execution tool version `code_execution_20260120` or later.